**Q: We're several releases behind, on self-hosted Claude Managed Agents 0.16.0. Going to 0.20.0, I only do the changes listed for 0.16.0, right?**

Not quite. The release-specific changes stack up, so an older starting point inherits the work of the newer ones. Coming from 0.16.0, you make the changes listed for 0.18.0, for 0.17.0 and for 0.16.0. A deployment on 0.17.0 makes two sets: those for 0.18.0 and those for 0.17.0.

You don't have to install the releases in between, but their changes still apply to you. For example, your 0.16.0 clients must stop sending `user.define_outcome` (a 0.16.0 item), rename custom tools that start with `ant__` (a 0.17.0 item), and send no more than 50 events per request (a 0.18.0 item).